For the six weeks before a product launch, a toy company wants its lead packaging designer to have more Claude room than the rest of her department, then go back to normal. The developer's idea is to raise the whole department's cap and lower it later.

On Claude Enterprise, the Spend Limits API changes just the one person. `POST /v1/organizations/spend_limits` sets a per-user override, which pins the designer to a specific limit regardless of what she would otherwise inherit. After launch, `DELETE /v1/organizations/spend_limits/{spend_limit_id}` clears it. Both calls need an Enterprise Admin API key with the `write:spend_limits` scope.

The second step deserves care. Deleting the override returns her to the inherited limit from her group, seat tier or the organization default, but if no such limit exists, she is left unlimited.